**What does the Dynatrace plugin for Claude Code actually let me do?**

The Dynatrace plugin, listed in the Claude marketplace on claude.com, connects Claude Code to your Dynatrace environment. Its listing names three jobs for that connection: investigating production issues, reviewing deployments and checking for vulnerabilities. All three are done with real data from your Dynatrace environment, pulled directly into the Claude Code session you are working in. If something misbehaves in production, for example, you can investigate it from that session with the Dynatrace data already in front of Claude Code.